Lucía reviews Claude's changes and constantly retypes file locations, sometimes into her next prompt, sometimes into her editor's search box, sometimes into a message to a colleague.

In the Code tab of Claude Desktop, right-clicking any file path in the chat, the diff viewer, or the file pane opens a context menu that covers these chores:

- **Attach as context** adds the file to her next prompt.
- **Open in** opens the file in an installed editor such as VS Code, Cursor, or Zed.
- **Show in Finder** on macOS, or **Show in Explorer** on Windows, opens the folder containing the file.
- **Copy** is a submenu offering **Absolute path**, **Relative path**, or **Filename**.

For the message to her colleague, she picks **Copy** and then **Relative path**. To have Claude consider the file next, she picks **Attach as context**.